**Q: Halfway through a message thread, can I switch thinking off for the easy follow-ups, then back on later?**

Not within that thread. When a Claude API request uses the `thread` field, the `thinking` configuration is fixed for the message thread. That includes `type`, so choose it before you start.

Two parts of `thinking` are exempt and can still change:

- `display`, which sets the text that thinking blocks hold, for example `"summarized"` or `"omitted"`.
- `block_binding`, which is part of preserved thinking and needs the `thinking-binding-controls-2026-08-01` beta.

If your goal is only to stop seeing reasoning text on simple turns, set `display` to `"omitted"` for them. That empties the blocks but doesn't change what Claude generates or what you're billed.